`content` on an `advisor_tool_result` block is a union type in the Claude API advisor tool (beta), so it can take more than one shape. One member of the union is an error object:

```json
{"type": "advisor_tool_result_error", "error_code": "max_uses_exceeded"}
```

This object appears when a request exceeds `max_uses`, the optional field in the advisor tool definition that caps how many times the advisor model is consulted per request.